`updated_at` on a Claude Compliance API chat might stay the same when a tag changes, so an incremental Claude Enterprise export keyed on it can miss tag edits. The Activity Feed's `claude_chat_tags_updated` activity tracks them, but it lists only the IDs of the changed tag keys (prefix `tkey_`), never a key's text or a value. To read a key's text, get the tag key by its ID with an Enterprise Admin API key that has the `read:project_tags` scope.